**Anatomy of a beta header: the fallback credit case**

On Claude Platform, some capabilities are available before they join the standard API. A developer opts in by sending a beta header, a named value that gives a request access to an experimental feature or a new model capability. Fallback credit is one such feature. It reduces what a developer pays to retry a refused Messages API request on another model: the part of the conversation that the first model read from its prompt cache is billed at the read price on the retry, not the higher write price.

The headers that can enable fallback credit each combine a prefix with a date:

| Prefix | `2026-07-01` | `2026-06-01` |
| --- | --- | --- |
| `fallback-credit-` | `fallback-credit-2026-07-01` | `fallback-credit-2026-06-01` |
| `server-side-fallback-` | `server-side-fallback-2026-07-01` | `server-side-fallback-2026-06-01` |

These four values are alternatives. A request needs one of them, not a set, and it does not need a header from each family.

The grid is not equally valid everywhere, because the cloud platform that serves the request determines which cells count. The top row holds on every supported platform, including its earlier-dated cell: `fallback-credit-2026-06-01` stands as an alternative to `fallback-credit-2026-07-01` wherever fallback credit is offered. The bottom row is limited to the Claude API, Claude Platform on AWS, Claude Models on Google Cloud (Anthropic managed) and Microsoft Foundry.

A valid header is one requirement among several. In a hand-written retry, the beta goes on both the first request and the retry, and the retry carries the refusal's `fallback_credit_token`. Fallback credit works only on the Messages API and on select models, and Managed Agents does not offer it.